**Newbie here. The scripts inside an Agent Skill: can they do anything a normal script on my laptop can?**

No. When you use Agent Skills through the Claude API, they run inside the code execution container, the sandbox behind the code execution tool, and it has two limits your laptop lacks. First, it has no network access, so a Skill's script cannot make external API calls. Second, nothing can be installed at runtime, so only the packages pre-installed in the container are available. Before writing a script, compare its imports against the code execution tool's available packages, and leave out any step that depends on reaching an outside service.